**Avoiding failed edits after you close the laptop**

File edits by Claude Code on a remote machine can fail while Claude Desktop is disconnected from it, depending on how the SSH session was started. If you plan to leave the task running and go offline or quit Desktop, make the choice at the start of the session, before you disconnect. The option to leave out is the worktree, since edits inside one are what can fail without Desktop connected.